Three parties hold control in the Model Context Protocol (MCP), the protocol Claude Code uses to connect to servers: the user, the application and the model. Each one is matched to a different server component. What the model controls is Tools, used for actions. The application is in charge of Resources, used for data access. Control by the user applies to Prompts, the template component.